**Q: I run an MCP extension for organizing tools in production. I figured working groups mostly argue until everyone agrees. Is my deployment experience of any use to the Progressive Disclosure WG?**

Yes, it is the kind of input the group asks for. The MCP Progressive Disclosure Working Group has chosen not to chase consensus early on. It aims to document the trade-offs among ways of organizing Model Context Protocol primitives, based on feedback from real-world experience. It also solicits deployment experiences and feedback from people who use the extensions, and relies on that feedback to prioritize feature development and changes. Reports on what worked and what broke for your clients, servers or gateways feed both the trade-off documentation and the priorities.